**Building my first chatbot loop in Python. After Claude replies, what exactly do I add to my list before the next call?**

Add two entries per turn. The Claude Messages API is stateless by default, so each request carries the entire history. First append an `assistant` message that holds the previous response's `content` array unchanged, then append the new `user` message:

```python
import anthropic

client = anthropic.Anthropic()
messages = [{"role": "user", "content": "Hello, Claude"}]
message = client.messages.create(
    model="claude-opus-5-6", max_tokens=1024, messages=messages
)

messages.append({"role": "assistant", "content": message.content})
messages.append({"role": "user", "content": "Can you describe LLMs to me?"})
message = client.messages.create(
    model="claude-opus-5-6", max_tokens=1024, messages=messages
)
```

Keep the array whole. During tool use, its `thinking` and `tool_use` blocks must go back exactly as they arrived.